# Troubleshooting: An Older MCP SEP Pull Request Is Not Moving

**Applies to:** authors of Model Context Protocol (MCP) Specification Enhancement Proposals (SEPs) whose pull requests were opened before the six-month release cycle took effect. Dates come from the MCP roadmap updated on 2026-11-16, which targets the first release on that cycle for March 30, 2027.

**Symptom: you expected a release in December 2026.**
That target was replaced. The next specification release is now aimed at March 30, 2027, and it uses the planning completed in August 2026.

**Symptom: you suspect the pull request has lapsed and plan to reopen it as new.**
Leave it in place. Pull requests from before the cycle remain valid, and their numbers, discussions and completed decisions carry over. Closing and recreating one is unnecessary.

**Symptom: the proposal has had no further formal review.**
Check two prerequisites, both required before the next formal review:

1. Sponsorship from a working group or from the Core Maintainer group.
2. An entry in the SEP review queue.

**Symptom: both prerequisites are met, but the wait is long.**
See whether the SEP falls within one of the roadmap's priority areas. Maintainers spend their limited review time there first, giving those SEPs expedited review and the best odds of acceptance. A proposal outside the areas is not turned down automatically, but it waits longer and needs stronger justification.

**Symptom: the SEP was accepted earlier, and you are unsure whether it will ship in March.**
Acceptance still stands, but it is not sufficient. To be part of the release, the SEP has to be Final and merged by the soft freeze date, 2.5 months ahead of the release. The Core Maintainer review window closes on that same date.